**Q: When commercial-legal asks me to categorise a new matter and say how sensitive it is, what are the options?**

Those are two items in the intake interview that `/commercial-legal:matter-workspace new <slug>` runs in the commercial-legal plugin of Anthropic's claude-for-legal repository. For matter type, the `matter-workspace` skill lists seven choices: vendor MSA, customer agreement, NDA, SaaS subscription, amendment, renewal or other. For confidentiality level it lists three: standard, heightened or clean-team. Choosing heightened prompts extra care in cross-matter settings. A deal that fits none of the six named types goes under other.